**Expires** is the setting in the Claude Console that determines how long a Developer API key lasts. A Developer API key is the secret that lets code call Claude through the Claude API. The value is chosen in the dialog for creating the key, and it can't be changed later, so decide on the lifetime before you finish creating the key.